Halfway through a long refactor, Priya considers moving to a different model and wonders what it costs to send the whole conversation over again. So far she has guessed from how long she has been scrolling.

Claude Code can hand her script real inputs for that question. From v2.1.251, a `PreModelSwitch` hook runs before a switch that she or a client requested takes effect, and five of its input fields describe the cost of re-sending the conversation to the new model: `context_tokens`, `prompt_cache_warm`, `cache_ttl`, `estimated_cache_write_usd`, and `pricing`. Because the hook runs first, it can display the figure while the old model is still active. A sample input for `/model opus` from Sonnet 5 includes:

```json
{
  "context_tokens": 182340,
  "prompt_cache_warm": true,
  "cache_ttl": "5m",
  "estimated_cache_write_usd": 1.1396,
  "pricing": "catalog"
}
```

The dollar amount is an estimate, since the server may not re-cache everything.